**Q: Our C# app calls Claude through Vertex AI, and we're looking at the US multi-region endpoint and the EU region. Does Anthropic's SDK cover both, and did they come in the same version?**

Both were added, in two separate releases of Anthropic.Vertex, the Vertex AI package of the Anthropic C# SDK. Support for the Vertex US multi-region endpoint came first, in version 0.2.0 on 2026-04-03. The Vertex EU region followed a week later, in version 0.3.0 on 2026-04-10.

A project pinned to 0.2.0 therefore has the US multi-region endpoint but predates the EU region addition, and 0.1.0 (2026-03-16) predates both. For the two together, 0.3.0 is the first release that came after both additions.